Zapier's MCP platform strategy, as Anthropic's Claude Enterprise case study described it, had several strands in progress. MCP stands for Model Context Protocol. Zapier was creating internal MCP servers that help Claude navigate its codebase and was building team-specific tools for areas like developer experience and design. The company was also exploring how Claude could power more sophisticated customer-facing agents through its platform.